**Is it true that Anthropic's retail guide connects AI certifications to promotions? And what does it say about mentoring?**

That's right. Anthropic's Enterprise AI Transformation Guide for Retail says certification programs validate competency and signal organizational commitment when they are tied to promotion decisions. On mentoring, the guide describes peer mentorship programs that pair experienced AI users with beginners. It credits these programs with two results at once: they build skills, and they create support networks.